**Q: I'm puzzling over how to remember which window belongs to which participant in my Zoom Video SDK Windows app. How does the Zoom plugin's example keep track?**

The `VideoCanvasManager` class in the Windows video-rendering example of the Zoom plugin for Claude (Anthropic's knowledge-work-plugins repository) stores self video apart from remote users. Self video gets two members of its own, an `HWND` window handle and an `IZoomVideoSDKCanvas*`. Remote users are tracked with two `std::map` members keyed by `IZoomVideoSDKUser*`. One map gives each user's window and the other gives each user's canvas:

```cpp
// Self video
HWND m_selfVideoWindow;
IZoomVideoSDKCanvas* m_selfCanvas;

// Remote users: user -> window mapping
std::map<IZoomVideoSDKUser*, HWND> m_userWindows;
std::map<IZoomVideoSDKUser*, IZoomVideoSDKCanvas*> m_userCanvases;
```

`SubscribeToUser` looks the user up in `m_userWindows` and returns early if that user is already subscribed.